Folding several single-purpose Skills into one wider Skill reduces how many must travel with a request. Sending each task type to its own group of Skills has a similar effect without merging anything. Architects reach for these two options when a role, such as engineering or finance, outgrows what one call can include. The constraint behind them is the Claude API's limit on Agent Skills (packaged instructions for Claude), which is 20 per request.